**Lost count of the `build()` calls**

*Help wanted:* I'm creating an Anthropic Java SDK client that uses my own OpenTelemetry tracer provider and the `CONTENT` content mode, and the nested builders keep tripping me up. Can someone post the complete expression?

Here it is:

```java
var envOptions = OpenTelemetryOptions.fromEnv();
var client = AnthropicOkHttpClient.builder()
    .fromEnv()
    .openTelemetry(envOptions.toBuilder()
        .tracerProvider(tracerProvider)
        .traces(envOptions.traces().toBuilder()
            .contentMode(OpenTelemetryContentMode.CONTENT)
            .build())
        .build())
    .build();
```

There are three `build()` calls, read from the inside out. The first finishes the trace options, where `contentMode` is set. The second finishes the `OpenTelemetryOptions`, where `tracerProvider` is set. The third finishes the client. Starting from `OpenTelemetryOptions.fromEnv()` keeps the options that `fromEnv()` read, and `tracerProvider` is your own `SdkTracerProvider`.